**Every Claude issuer lives on identity.anthropic.com, so allowlisting that host should be enough, shouldn't it?**

It isn't, and it would let other customers' users in. In Enterprise Managed Auth for Claude connectors (Team and Enterprise plans), Claude issuer URLs look like `https://identity.anthropic.com/issuers/<issuer-id>` and differ from one another only in the path. A host match or prefix match therefore accepts identity assertions, the signed JWTs exchanged for access tokens, that were issued for other customers. Your authorization server must compare the `iss` claim as an exact string, whole URL with path included, against the trusted issuers of the workspace the assertion resolved to. Perform this Issuer check before fetching any keys.